**Worked example: an invite flow from spec to shared link in Claude Cowork**

Mira, a product designer, wants early reactions to a new invite flow. She uses Claude Cowork to build a clickable HTML prototype from her team's real design system components, a design task for early concept testing that Claude Academy puts at about 15 minutes.

She begins with a working folder on her machine called Prototypes / Invite-Flow. A folder like this gathers the flow description or spec, the component library export, the tokens and sample content. Hers includes `invite-flow-spec.docx`, `tokens.json` and `design-system.css`. She points Cowork at the folder and asks for the prototype. Cowork reads the files and writes the HTML back into a subfolder, at `prototype/index.html`.

Once the build is one she would show a participant, she asks for a single place to view it:

```
Publish that prototype as an artifact. Add a small "v2, v3" version stamp in the corner.
```

Each reviewer and test participant now gets the same link, which avoids emailing a file that goes stale. To refresh the artifact, she re-runs the skill or schedules it.

This is also the moment to capture her standards. The `/design-handoff` skill that ships with the Design plugin is generic, so she tells Cowork:

```
Make what we've done in this task so far into a skill, or edit the /design-handoff skill with my feedback.
```

Over a few minutes of conversation she layers in her team's component naming, data fixtures, interaction conventions and prototype wrapper page. From then on the skill runs with those standards.